**We have years of product specs sitting in a folder. Wouldn't those be the best material for teaching the Product Counsel Plugin how we think about risk?**

They're the wrong documents for that job. The `cold-start-interview` skill of the product-legal plugin (the Product Counsel Plugin in Anthropic's claude-for-legal repository) lists reading PRDs, or product requirements documents, instead of review docs as a failure mode. Its reasoning: "The PRD tells you what the feature does. The review doc tells you what the lawyer worried about. You want the second one." The interview is trying to learn the company's risk calibration, meaning where counsel blocked launches and where counsel waved them through. For that, the skill has Claude read 10 past launch review docs from the tracker or Drive.